Subtitles for three hundred lecture videos are being cleaned up as one large batch. The developer wants to pause the lead agent and assumes that aiming the stop at the lead by ID will leave the batch out of it.

That assumption fails on Claude Managed Agents (beta). The batch is a workflow run, started through dynamic workflows, a feature for work with many pieces that is on by default for the `multiagent_20261001` type. The lead agent works on the session's primary thread. As far as open runs and their threads go, these two events are equivalent:

```python
# Python SDK event payloads
aimed_at_primary = {"type": "user.interrupt", "session_thread_id": primary_thread_id}
untargeted = {"type": "user.interrupt"}
```

Whatever the dynamic-workflow interrupt rules do to an open run after the untargeted event, they also do after the one naming the primary thread. Treat both alike while a run is open.